Jentic's listing in the Claude marketplace opens with a description of the problem it addresses. Finding the right API, it says, "usually means a dozen tabs, a few directories, and an afternoon reading docs." The listing then claims that Jentic "turns that into one question," asked from inside Claude against a catalog of more than 10,000 APIs.